The Domain Driven Design plugin is described in its Claude marketplace listing as "Principal Driven Domain Design". The listing, which credits Lex from SigmaStudioz as the maker, names four things that the plugin offers: principal-level domain architecture, reusable engines, module gap tracing, and explicit agent handoffs. The plugin's name and the phrase in its description differ, so "Domain Driven Design" is the title and "Principal Driven Domain Design" opens the description.